**Q: Java SDK, batch requests, Claude Opus 5.6. What's the highest `maxTokens` I can set?**

128,000. That is the ceiling Claude Opus 5.6 places on `max_tokens`, the output limit, in a batch request. The field is spelled `maxTokens` in Java and PHP and `MaxTokens` in C# and Go, and the cap is the same in each language.

Anything above 128,000 returns an error. Sending the `output-300k-2026-03-24` beta header doesn't change that result on Claude Opus 5.6, so a batch request for 150,000 tokens fails with the header or without it. Before you submit a batch to this model, check that every request in it asks for 128,000 tokens or fewer.